A freelance data engineer can't open an SSH session to a client's server in Claude Desktop. The error says that the host key isn't trusted, and the **Review new key** button that a colleague described isn't there.

A host key is the key that a machine presents over SSH, and the next step after Desktop refuses one depends on what the error offers. If Desktop names a command or a setting, he should do what Desktop says, but trust a key only if its fingerprint matches the machine's own.

In three cases he should check the host key from a terminal instead, by connecting with `ssh` on his computer:

* Desktop shows no button, command, or setting.
* Desktop shows `Couldn’t show the new key`.
* Desktop refuses the key again.

On Windows, that terminal should be PowerShell, because Desktop doesn't use the `ssh` in Git Bash or WSL.